**I'm new to Claude Code plugins and keep seeing the word "skill". What is a skill actually supposed to be?**

The skill-development skill in Anthropic's plugin-dev toolkit defines skills as modular, self-contained packages that extend Claude's capabilities by providing specialized knowledge, workflows and tools. To make the idea concrete, it compares them to "onboarding guides" for specific domains or tasks. In its words, skills "transform Claude from a general-purpose agent into a specialized agent equipped with procedural knowledge that no model can fully possess." A skill is therefore a package of knowledge, workflows and tools for one domain or task.